A sales operations analyst spent last month merging repeated records in Apollo.io. Now the team plans to load leads in bulk, and she wants to know which fields get saved and whether anything guards against duplicates.

The `sequence-load` skill, from the partner-built Apollo plugin for Claude Code and Cowork, creates a contact for each enriched person with the tool `mcp__claude_ai_Apollo_MCP__apollo_contacts_create`. An enriched person is a lead whose details were looked up earlier in the same step. The call passes:

- `first_name`, `last_name`, `email`, `title` and `organization_name`
- `direct_phone` or `mobile_phone`, if available
- `run_dedupe` set to `true`

The last setting addresses her concern, since it turns on deduplication for each contact created. Phone numbers are included only when there is one to include. The skill collects all the created contact IDs, which it needs in the next step to enroll those people in the sequence.